"Concept <> entity ambiguity" is the first of three failure modes of analytics agents described in Anthropic's June 3, 2026 article "How Anthropic enables self-service data analytics with Claude". It occurs when a data model offers hundreds of viable options, out of potentially millions of fields, and the agent is unable to choose the fields that best answer a user's question. The article's example is measuring the number of active users: which actions constitute being "active", whether fraudulent users are included, and what lookback window applies.